Before adding anything to Claude, Jonas likes to know what it contains. He is a freelance sound engineer who goes to shows on his nights off, and a friend has told him he can look up tickets from inside Claude. His question is simple: which tools come with that, and how many are there?

The StubHub listing on the Claude marketplace, at claude.com/marketplace/plugins/stubhub, answers under its "Tools" heading. It provides three tools:

```
event_search
fetch_listings
highlight_listing
```

That list of `event_search`, `fetch_listings` and `highlight_listing` sits beside the listing's description of StubHub as a way to explore live events directly from Claude, with live ticket availability, pricing and view quality in real time. If Jonas is satisfied with those three tools, he can select "Add to Claude" on the same page.